An animation-preview service has Claude render frame sequences, and long clips get cut off. One teammate remembers a 90-second cap and wants to apply it to every job. Two different limits exist in Claude's code execution tool. Any tool call, from bash or from the text editor, that runs past the maximum execution time returns the error code `execution_time_exceeded`. The 90-second figure is an additional wall-clock limit on each REPL cell, and it applies when programmatic tool calling is used.

Programmatic tool calling comes with tool version `code_execution_20260120` or later and isn't available on Claude Haiku 4.5. The service should handle `execution_time_exceeded` in every setup and prompt Claude to render in smaller batches. If it adopts programmatic tool calling, each cell also has to finish within 90 seconds.